The Compliance API call below downloads the current text of a Claude Docs document for a Claude Enterprise organization. This capability is in beta.

```
GET /v1/compliance/apps/code/artifacts/{artifact_id}/content?multi_file_format=zip
```

The response is a ZIP archive containing one Word (.docx) file for each tab that holds text. It leaves out comments, uploaded files, and edit history.